**Q: I'd like to study one of Claude Code's bundled mods while it runs. What's inside a mod folder, and how do I load one from a checkout?**

Every folder for a mod (a Claude Code plugin whose behaviour lives in a hooks module) under `mods/` in anthropics/claude-code is a complete plugin with three parts:

- `.claude-plugin/plugin.json`;
- `hooks/hooks.json`, which names the hooks module;
- TypeScript under `hooks/`, typed against the plugin API's declarations with `import type … from 'claude-code'`.

Those declarations are kept in `types/` within the `mods/` folder. To run a mod from its source code, point Claude Code at its folder with `--plugin-dir`. For the `diff` mod, the command is:

```
claude --plugin-dir mods/diff
```